**Is there a simple way to use a recap I wrote and not deal with invalid thinking at all?**

Yes: keep no turns. Put your recap and the next instruction together in one user message and send only that:

```python
messages = [{
    "role": "user",
    "content": "Summary: we settled the recipe app's data model. Next: draft the test plan.",
}]
```

Claude models with preserved thinking, such as Claude Fable 5.1, check earlier thinking blocks against the conversation that produced them. This request to the Claude API contains no earlier thinking, so there is nothing to fail, and the thinking Claude produces afterward is valid. The trouble with a summary written by your code arises when you keep earlier turns after it, because their thinking followed messages that the summary replaced.